A museum guide app answers visitor questions in two ways. On an exhibit screen, the Go backend already knows which catalog entry the visitor is viewing. In open chat, Claude calls a lookup tool that the developer wrote, and the backend returns matching entries. The developer assumes that he needs two separate formats for feeding catalog text to the model.

One format serves both paths. The Claude API's `search_result` block, which passes the developer's own retrieved text to Claude for cited answers, is accepted in two places: in a user message or inside a tool result.

For the exhibit screen, he places the block in the user message, which the Go SDK builds with `anthropic.NewUserMessage`. For open chat, the `search_result` blocks go inside the tool result that answers Claude's lookup call. Whichever placement he uses, cited text is returned on each `TextBlock`'s `Citations`.